**`cache_creation_input_tokens` and `cache_read_input_tokens` on a dream**

These two fields in a dream's `usage` object report prompt cache activity in the Claude API's Dreams API (beta). `cache_creation_input_tokens` counts the dream's input tokens that were written to the prompt cache, and it covers both the 5-minute and the 1-hour cache durations. `cache_read_input_tokens` counts the dream's input tokens that were read from the prompt cache. A dream is an asynchronous job that reads a memory store and past sessions and writes a reorganized version of that store.